**Q: First time writing the code that carries out Claude's computer use actions. What habits should I build in from day one?**

Three: wait, validate and log. Some applications need time to respond, so pause briefly after an action. Confirm that a requested action is safe and valid before you run it, such as rejecting a `left_click` outside the display. Record each action's type, params and result so that you can troubleshoot later. In Python:

```python
import logging
import time

display_width, display_height = 1024, 768

def click_and_wait(x, y, wait_time=0.5):
    click_at(x, y)
    time.sleep(wait_time)

def validate_action(action_type, params):
    if action_type == "left_click" and "coordinate" in params:
        x, y = params["coordinate"]
        if not (0 <= x < display_width and 0 <= y < display_height):
            return False, "Coordinates out of bounds"
    return True, None

def log_action(action_type, params, result):
    logging.info(f"Action: {action_type}, Params: {params}, Result: {result}")
```

Here `click_at` is your own click function.